**Need exact per-token rates for a spreadsheet: Claude Mythos 5.2 versus Claude Mythos 5.1, with cached input included.**

All prices are in USD per million tokens:

| Token type | Claude Mythos 5.1 | Claude Mythos 5.2 |
|---|---|---|
| Input | $10 | $8 |
| Output | $50 | $40 |
| Prompt cache reads | $0.25 | $0.20 |

Claude Mythos 5.2 is cheaper in every row. A workload of one million input tokens and one million output tokens costs $48 on `claude-mythos-5-2`, compared with $60 on `claude-mythos-5-1`. The cache read price differs by model, so apply the $0.20 figure to Claude Mythos 5.2 rather than to every Claude model in the sheet. After migrating, re-baseline cost and latency on your own traffic.